Thursday, December 17 at 11 AM PT was the time Anthropic set for a live webinar with the builders of one of its products. The subject was Claude Duet, a proactive agent for work, and the aim was to let attendees see it in action. Anthropic invited registrations in its post of December 10, 2026, which also pointed to the help center for guidance on getting started.